**Thousands of log lines clogging an operations assistant**

Priya runs the on-call tooling for a delivery company. Her assistant pulls an hour of error logs from one Model Context Protocol (MCP) server and files tickets on another, but every log line passes through the model first, and the conversation fills up before any ticket exists.

MCP programmatic tool calling, also called code mode, fits this job. The model writes a script, and the host application runs it in a sandbox. Each function call in the script is intercepted and routed through the host broker, the part of the host that forwards calls to the right MCP server. The log data and ticket creation move between servers and never enter the model's context. Only the sandbox's output comes back, such as this one line:

```typescript
console.log(
  `Filed ${uniqueErrors.size} tickets from ${logs.entries.length} error logs`,
);
```

Priya's host has to implement the sandbox environment for this to work.